Omar is a project manager writing a ticket for an engineer who will stream Zoom events into the company's scheduling tool. He wants a checklist of what must exist before any code is written.

The `setup-zoom-websockets` skill in the partner-built Zoom plugin for Claude, in Anthropic's knowledge-work-plugins repository, gives three prerequisites for Zoom WebSockets, the persistent connection that delivers events. The first is a Server-to-Server OAuth app in the Zoom Marketplace. The second is that app's Account ID, Client ID and Client Secret, which are used to request an access token. The third is a WebSocket subscription with events enabled. For complete authentication flows, the skill points to the zoom-oauth skill. For trouble, it says to use the 5-Minute Runbook (`RUNBOOK.md`) before deep debugging. Omar can list the three items in the ticket and add both pointers.